**Q: Which keys can go in the sandbox `network` dict in the Python Agent SDK? Are any required?**

None is required. The dict has the type `SandboxNetworkConfig`, a `TypedDict` declared with `total=False`, which makes every key optional. Set only the keys you need and pass the dict as the `network` key of `SandboxSettings`. It has nine keys:

```python
class SandboxNetworkConfig(TypedDict, total=False):
    allowedDomains: list[str]
    deniedDomains: list[str]
    allowManagedDomainsOnly: bool
    allowUnixSockets: list[str]
    allowAllUnixSockets: bool
    allowLocalBinding: bool
    allowMachLookup: list[str]
    httpProxyPort: int
    socksProxyPort: int
```

The names are camelCase even though this is Python. Not every key applies everywhere: `allowUnixSockets` and `allowMachLookup` are macOS only, and `allowManagedDomainsOnly` has no effect when set through SDK options. The settings apply to sandboxed Bash commands when the sandbox's `enabled` key is `True`.